**Does a service account carry its own authorization?**

*I've always thought of a service account as the thing you attach permissions to. Is that how Claude API service accounts work?*

Not in the Claude API. There, a service account is a pure identity, made of a name plus an organization. Authorization lives on whatever references the service account, which means federation rules. If you are trying to work out what a non-human identity such as `ci-deploy-bot` is authorized to do, examine the federation rules that reference it. The identity itself can be read with the Get Service Account endpoint, `GET /v1/organizations/service_accounts/{service_account_id}`, using an OAuth access token with the `org:admin` scope. That endpoint doesn't accept Admin API keys.